**Java tools losing the network in the Claude Code sandbox**

If Java tools lose network access in the Claude Code sandbox after an update, the fix is to reinstall one package with the option `--prefix ~/.npm-global`. The background is a change from December 10, 2026: version 2.1.345 made the sandbox search your PATH for that package. Its name is:

```
@anthropic-ai/sandbox-runtime
```